**Q: A coworker says she can tick off her Asana tasks inside a Claude chat. I thought Claude could only write text back. How is that possible?**

She is using an interactive connector. These are Claude connectors that display a live app directly inside the conversation, where an ordinary connector would return a text-only response. The interface might be an analytics dashboard, a task board or a design tool, and you work with it without leaving the chat.

With Asana, asking Claude about your project status can bring up your board right in the conversation, so you see the board itself and not only a description of it. From there you check off tasks and update statuses while you keep talking to Claude in the same place.